Artifact links are a way to share work made in Claude. An artifact is a doc, tracker, or similar item created from a chat, and a user can share a link that lets others view and edit it directly on its own webpage. Links are an option alongside adding teammates and setting their access. What can be shared depends on the user's Claude plan.